**Q: We start every Claude Code self-hosted runner with `--release-idle-session-min 30`, so no quiet session can hold a slot for more than half an hour. Do we need anything else?**

Yes, set `--kill-session-after-min` too. The idle flag only releases sessions that the runner counts as idle. A session that doesn't count, for example one whose turn ended while a background task keeps running, holds its slot past the 30 minutes. `--kill-session-after-min` is the backstop for those, and it belongs above your longest expected session:

```bash
claude self-hosted-runner \
  --environment-secret-file /etc/claude/environment-secret \
  --base-dir '<writable-dir>' \
  --release-idle-session-min 30 \
  --kill-session-after-min 480
```

Replace `<writable-dir>` with your runner's base directory. Self-hosted environments are in public beta on Team and Enterprise plans.